# Worked example: a new owner reviews her Claude for Government profile

Dana has just been made an owner of her organization in Claude for Government. She opens the **Account** tab and goes through its four fields, Email, Organization, Role, and Seat tier, in order.

**Email.** The field shows the address she signs in with, and it is correct, but her surname is misspelled on her account. Her name and email come from her agency's directory, so she sends the correction to the team that runs the agency's identity provider or directory.

**Organization.** This field gives the organization she belongs to within her agency's tenant, and it is right. A colleague, Luis, finds the wrong organization in his own profile. Users cannot move themselves between organizations, so he asks his organization's owner, who can forward the request to a tenant administrator.

**Role.** It reads Owner, as she expected.

**Seat tier.** Here Dana sees "No seat assigned". That explains her morning: she was able to sign in and look around the portal, but she could not send Claude a single message. On the **Usage** tab, "No seat tier assigned" appears in place of an allowance.

The usual remedy is to ask the organization's owner for a seat, and Dana is an owner herself. Because she is an owner viewing her own profile with no seat, the page offers a link straight to **Admin → Users**. She follows it and assigns herself a seat.